**Checklist for switching on the advisor in a Messages API call?**

*Short version, please.*

The advisor tool lets your working model (the executor) consult a stronger model (the advisor) during generation. A Claude Messages API request needs three things:

1. The beta header `advisor-tool-2026-03-01`, because the feature is in beta.
2. An entry in the `tools` array with type `advisor_20260301`, name `advisor`, and the advisor's model ID.
3. The executor's model ID in the request's top-level `model` field.

A tool entry that names Claude Opus 5.6 as the advisor looks like this:

```json
{
  "type": "advisor_20260301",
  "name": "advisor",
  "model": "claude-opus-5-6"
}
```

The `model` inside that entry identifies the advisor only, and it must form a valid pair with the executor.